A marathon organizer's agent has a note saying the course has nine water stations when there are eleven. The developer launches a full notes cleanup with the command "fix the count in the water stations section," and the result still says nine.

That outcome is expected. A dream in Claude Managed Agents (research preview, Claude API) is a synthesis pass over its inputs, a memory store and past session transcripts. It is not an editor applied to the store's text. Imperative directives in `instructions` that target specific lines, of the form "change sentence X to Y" or "fix the count in section Z", generally produce no change. The field suits high-level guidance such as focus areas or output conventions.

To correct the number, the developer uses the Memory Stores API directly on the dream's output store and edits that individual memory.